The Xero plugin for Claude connects Claude to Xero with read-only access, meaning Claude can retrieve data through the connection but not change it. The plugin's Claude marketplace listing also makes a statement about data handling: "Any data retrieved is used only to respond to your questions and is never stored between sessions."